Kenji has two reusable review routines for Claude Code, one for accessibility and one for performance. He wants strangers to be able to find and install them, but he isn't sure how to lay out the files.

What he needs is a Claude Code plugin containing skills. In the plugin project, he creates a `skills` directory that follows a file structure similar to the `.claude` directory. Each skill gets its own folder, with a `SKILL.md` file inside:

```
skills/
  accessibility-audit/
    SKILL.md
  performance-check/
    SKILL.md
```

Next, Kenji distributes the plugin to a marketplace, the place people add and install plugins from. After that, other users can discover the plugin and install it into Claude Code for themselves. This route is best for skills like his that aren't too project-specific.